Joining the volume's `mountPath` to the projection's `path` gives the location of a pod's identity token for Claude API Workload Identity Federation (WIF).

```yaml
volumeMounts:
  - name: anthropic-token
    mountPath: /var/run/secrets/anthropic.com
    readOnly: true
```

With `path: token`, the file is `/var/run/secrets/anthropic.com/token`. The Kubernetes pod also identifies its rule, organization and Anthropic service account through `ANTHROPIC_FEDERATION_RULE_ID`, `ANTHROPIC_ORGANIZATION_ID` and `ANTHROPIC_SERVICE_ACCOUNT_ID`, and it must set `ANTHROPIC_WORKSPACE_ID` if the rule covers multiple workspaces. The file location itself goes in `ANTHROPIC_IDENTITY_TOKEN_FILE`.